**The `uri` parameter of MCP `resources/read`**

`uri` is the required string parameter that identifies the resource to read in a `resources/read` request, which a client sends to a server in the Model Context Protocol (MCP) 2026-07-28 schema. The URI can use any protocol, and it is up to the server how to interpret it. A `file` URI is one possible value:

```json
"uri": "file:///project/src/main.rs"
```